**Q: New to this. If an MCP tool argument ends up in an HTTP header, what stops someone from slipping a line break in there and adding headers of their own?**

That attack is header injection: a malicious value containing control characters, especially `\r\n`, can let an attacker add extra headers or end the header section early.

SEP-2243, the Model Context Protocol proposal for Streamable HTTP headers (created 2026-02-04, now Final), addresses it on the client side. Clients MUST follow its Value Encoding rules, which ensure that control characters never appear in header values and that non-ASCII values are encoded with Base64. A value that is unsafe as plain ASCII travels in this wrapped form:

```http
Mcp-Param-{Name}: =?base64?{value}?=
```